Yuki's tea-subscription chatbot, written in Python, has to show replies, run her shipping lookup, and quit once the turn has really ended. Her draft breaks on any idle signal. The Claude Managed Agents (beta) event loop for agents with custom tools opens the stream first, sends the `user.message` second, and checks the stop reason before leaving:

```python
with client.beta.sessions.events.stream(session.id) as stream:
    client.beta.sessions.events.send(
        session.id,
        events=[
            {
                "type": "user.message",
                "content": [{"type": "text", "text": "Where is my order?"}],
            }
        ],
    )
    for event in stream:
        match event.type:
            case "agent.message":
                print("".join(
                    block.text for block in event.content if block.type == "text"
                ))
            case "agent.custom_tool_use":
                ...  # run the function, send user.custom_tool_result
            case "session.status_idle":
                if event.stop_reason and event.stop_reason.type == "end_turn":
                    break
```

For `agent.message`, only blocks whose `type` is `"text"` are joined. A `session.status_idle` event ends the loop only when `stop_reason` is present and its type is `"end_turn"`; otherwise the loop keeps reading.